**Can I see when a member turns the account advisor's memory off?**

Yes. Query `GET /v1/compliance/activities` in the Compliance API and look at `claude_user_settings_updated` activities, which record users updating their personal settings. Inside the `updates` array, an entry of type `account_advisor_memory_enabled` means the user changed their own switch for the account advisor's memory, on or off, in the organization named in the event.

The entry holds `previous_value` and `current_value`. Both are optional and may be a boolean or null. A member switching the memory off could look like this:

```json
{
  "type": "account_advisor_memory_enabled",
  "previous_value": true,
  "current_value": false
}
```

The change belongs to the organization the event names, so read it together with the activity's `organization_id`.